The prompt menu in Sofia's sales app is a hard-coded list of names. Whenever the operations team adds a template to its Model Context Protocol (MCP) server, someone has to tell her, and she ships an update just to show one more entry.

The app can ask the server what it has. In MCP specification version 2026-07-28, a client sends the `prompts/list` method, typed as `ListPromptsRequest`, to request a list of the prompts and prompt templates on the server:

```ts
interface ListPromptsRequest {
  jsonrpc: "2.0";
  id: RequestId;
  params: PaginatedRequestParams;
  method: "prompts/list";
}
```

The `params` object is required and has the type `PaginatedRequestParams`. Because this is a paginated request, Sofia should not assume that one reply holds everything; the result has an optional `nextCursor` string. Once a salesperson picks an entry, the app fetches that prompt by name with the separate `prompts/get` method.